**Internal help desk reply: "My MCP tunnel isn't in the picker"**

Hi Sam,

You wrote that a colleague created an MCP tunnel yesterday, but it doesn't appear when you pick an MCP server for Claude Managed Agents. The likely cause is the workspace that you have open. Our Claude Platform organization is split into workspaces, each tunnel is created in one of them, and the picker offers tunnels from the current workspace alone. The **MCP tunnels** list in the Claude Console is filtered the same way. Use the workspace picker in the Console sidebar to switch to the workspace where your colleague created the tunnel.

To be sure you're both talking about the same workspace, compare IDs. Open `platform.claude.com/settings/workspaces` and read the **ID** column, where each value starts with `wrkspc_`. The default workspace has a row there too. If an admin looks it up with the Admin API's List Workspaces endpoint, the default workspace shows up only when the request passes `include_default=true`.

You also asked why you can't edit tunnels. Your organization role is developer, which lets you view them in the Console and nothing more. Changing a tunnel there takes the admin organization role. Your API key won't get around that, because tunnels are managed with a `workspace:manage_tunnels` access token from Workload Identity Federation.

Before asking for a duplicate tunnel in your own workspace, note that the organization gets 10 active tunnels in total, whichever workspaces hold them.

The same boundary applies to your API traffic. Apart from organization-level requests like Admin API calls, every request runs in one workspace and reaches only the resources in it.